The migration's database connection is one of two extra things to check when upgrading self-hosted Claude Managed Agents from 0.17.0 or earlier. If it goes through a pooler in transaction mode, supply a direct connection in `migrate.database.url` (Kubernetes server values file) or `store.migrate_database_url` (Docker Compose). The second check covers `store.control_database_url` and `store.listen_database_url`: if you set either, it must point at the same database as `store.database_url`. Missing either check makes the migration or the server fail.